Two developers share an invoice-matching agent. The second one clones the repository, syncs a small prompt edit, and finds two copies of the agent in the account. The first developer had never committed `claude-lock.json`.

For Claude Managed Agents, Anthropic's hosted agent service, `ant apply` (the `ant` CLI's sync command) records the IDs of the resources it created in `claude-lock.json`. Without that file, the next `ant apply` creates duplicates. The lockfile stays beside the definition files, and in a repository both get committed.

The running app should not depend on the lockfile. The developers copy the IDs it needs, the agent and the environment, plus the deployment for a scheduled agent, into app config or env vars once. Entries are keyed by the path that the plan printed, so the agent's ID is found at:

```
resources["./agents/invoice-matcher.md"].id
```